**Scientific databases in Claude Science: still on by default as featured connectors?**

That setup belonged to the old Claude Science desktop app. In that app, which has closed, scientific databases were offered as featured connectors, and they were on by default. The current Claude Science, which you turn on inside Claude at claude.ai/science, packages them differently. You reach scientific databases through the skills and connectors in the Claude Science plugins. So if you're hunting for the old featured connectors after moving to Claude, the Claude Science plugins are the place to look for database access.